A session in Claude Managed Agents, the stateful interaction at `/v1/sessions`, carries three kinds of things. Resources are files, repos and memory stores, and they are attached at startup. Vault IDs are references to credentials for MCP. The conversation is an event stream that runs in both directions, with events going in to the agent and events coming out.